**Logging every event, but the workflow never shows up**

*My client records everything from `client.beta.sessions.events.stream()` in Python. The agent in my Claude Managed Agents session started a dynamic workflow run over a few hundred documents, and I can't find the workflow it wrote anywhere in the log. Am I filtering something out?*

Your filter isn't the cause. In Managed Agents (beta), the API returns the workflow that the agent wrote on no stream and no endpoint, so even a complete log lacks it. You can read material around it: `workflow_run.created` holds the names and descriptions of the run and its phases, and each thread exposes what the workflow gave it. Getting the workflow text means asking the agent to print it after the work is done, which is a paid turn.